`workspace:developer` and `workspace:inference` are the two `oauth_scope` values that keep a Workload Identity Federation issuer editable by an OAuth caller of the Claude Admin API. An issuer (`fdis_...`) registers an OIDC identity provider, and federation rules bind it to service accounts. If even one rule that the issuer backs has some other scope, such as `org:admin`, an OAuth caller cannot update the issuer. Permitted updates go out as `POST` to `/v1/organizations/federation_issuers/{issuer_id}`, and `GET` on that path reads the issuer.